An application that needs to know whether a tool call came from sandbox code can read that from the Claude API response: the `tool_use` block reports it in a field named `caller`. Logic that checks for code execution calls should look for `code_execution_20260120`, even when the request declared `code_execution_20260521` as its code execution tool. Response blocks use that single tag no matter which of the versions was requested, so a check against the newer string would not match.